`/setup-zoom-mcp` is a slash workflow in the Zoom plugin for Claude (`partner-built/zoom-plugin`). It decides when Zoom MCP fits and sets up a safe Claude workflow. In the example from the plugin's README, headed "Designing an MCP flow", the user names three things Claude should do: search meetings, pull recording resources and create follow-up docs.

```text
/setup-zoom-mcp I want Claude to search meetings, pull recording resources, and create follow-up docs
```